# Writing instructions for an agent that starts workflow runs (Claude Managed Agents)

With dynamic workflows in Claude Managed Agents (beta), the agent that the session runs writes a workflow, a program that runs other agents, for the work you describe. This lets it handle a task too large for one conversation, such as reviewing hundreds of documents. Every workflow it writes has its own phases and agents. You shape a run by telling the agent how to go about it, including how to split the work and what to do when an agent fails.

An example of such instructions:

```text
Review the product manuals in this session's files.
Describe the run you plan to start and wait for my approval.
Split the manuals by product line.
Have the final report revised until a review passes, for at most three rounds.
If an agent fails, continue, and tell me afterwards what failed.
```

**The approval line** matters because runs have no approval step. Left alone, the agent writes the workflow and starts the run in the same turn. Should an unapproved run start anyway, ask the agent to stop it.

**The revision line** uses the program's ability, inside a phase (a named stage of the run), to repeat work and pick its next step from what an agent returned.

**The failure line** covers a gap in the final status. After an agent fails, the server usually runs it once more on a new thread while the other agents carry on. On a second failure, the program either handles it or lets it end the run. A handled failure can still leave the run `completed`, so the agent must be told to report it.